**Why Cowork may be usable yet not covered by your BAA**

Being able to use Claude Cowork on a HIPAA-ready Enterprise plan does not mean that the Business Associate Agreement (BAA) covers it. Coverage of Cowork sessions in Claude Desktop begins only after a specific step, and the Primary Owner is the person who takes it. The trade-off is that cloud sessions become unavailable to the organization afterward. That step is applying the HIPAA configuration to Claude Code (local mode) and Cowork (local mode).